**When the organization's extra usage limit is the cap**

Two colleagues at an architecture firm compare notes. One was using Claude in a project channel in Slack, the other in a direct message, and both received a reply starting with the same sentence:

> Your organization has reached its extra usage spend limit, so I couldn't finish this turn.

Claude Tag, which is Claude working in Slack, posts this in either a DM or a channel when the organization's extra usage limit is the cap rather than a Claude Tag spend limit. A Claude Tag spend limit has its own wording, "You've reached a Claude Tag spend limit."

For the extra usage message, a claude.ai organization owner can raise the limit in the claude.ai admin settings under **Usage**, or it resets when the next usage period starts. Each colleague then mentions Claude in their original thread to retry.